A municipal water utility wants an agent to review pump sensor readings each Monday morning, and finance wants to keep an eye on what every run consumes. The developer planned to set a recurring trigger and a spending cap on the agent platform itself.

Neither exists in Claude Managed Agents on Amazon Bedrock (beta): scheduled deployments and session budgets are both unavailable. Each has a replacement.

For the Monday run, use Amazon EventBridge Scheduler, the AWS service that can start sessions on a schedule.

For consumption, track each session's `usage` field (`Usage` in C# and Go) in your own application. In Python, sessions are at `client.beta.sessions` on this client:

```python
from anthropic import AnthropicBedrock

client = AnthropicBedrock()
```

Because no session budget can be set, the utility's own code has to compare `usage` with whatever threshold finance chooses.